A 20-minute data import won't finish before Claude-written code stops waiting, which happens after about 4 minutes. In the Claude Messages API, the application answers within that time with one final result, not one marked `status: "running"`, and states in it that the import is still going. A later tool call, such as one to a status-reporting tool, can give Claude the output. An import that finishes in time simply gets its one final result on completion. These rules apply to programmatic tool calling.